Cache hits matter to the team behind a CAD drafting assistant, since its sessions run long. They want Claude to pick from a big catalog of geometry and rendering tools as needed, but they worry that bringing in new tool definitions partway through will throw away the cached prompt.

Their worry is valid for hand-edited requests. Changing the `tools` array alters the very front of the prompt prefix and invalidates the entire prompt cache.

The Claude API's tool search tool avoids this. It is a server-side tool that lets Claude discover tools from a large library without loading every definition into context. When Claude discovers a tool, its schema is appended to the request. Nothing is swapped out to make room, so the prefix cached so far stays intact and the prompt cache is preserved. The drafting assistant can gain a fillet or extrusion tool late in a session and keep its cache.